**How to add a Slack channel to Claude Tag with Terraform**

These steps use Anthropic's Terraform provider and the Claude Tag API, which is in beta and limited to Claude Enterprise organizations. Claude Tag governs Claude's behavior in Slack.

1. Put an Enterprise Admin API key in the `ANTHROPIC_API_KEY` environment variable, where the provider looks for it. Give the key `read:claude_tag`, and add `write:claude_tag` because you will apply changes.

2. In the provider block, set `organization_id` to the ID of your Claude Enterprise organization.

3. Look the channel up with the Claude Tag API before you write any resource. An empty result means you can go ahead and add the resource. If the channel comes back, it has been set up already, and you should either import it or write out each setting that you want to preserve.

4. For a channel that the lookup didn't return, write an `anthropic_beta_claude_tag_slack_channel` resource. The `slack` argument holds the IDs that Slack itself uses for the workspace and channel:

```hcl
resource "anthropic_beta_claude_tag_slack_channel" "incidents" {
  slack = {
    workspace_id = "T01ABCD2EFG"
    channel_id   = "C0123456789"
  }

  settings = {
    enabled = true

    instructions = <<-EOT
      Answer in the thread of the alert or report you're asked about.
      Lead with what's broken and who's affected, then the next step.
    EOT
  }
}
```

5. Run `terraform apply`. The channel is set up in Claude Tag, Claude is turned on there, and the instructions are stored.

Afterwards, leave `slack` pointing at the same channel. Changing it to a different channel causes a replacement, and when deletion protection is off, the replacement removes the original channel and permanently deletes its sessions and memory.